# Design note: running an MCP tunnel with our own server certificate

**Decision.** Our Claude Enterprise MCP tunnel on Docker Compose uses the "your own server certificate" option. We issue the certificate for the stack's proxy from a certificate authority (CA) in our certificate system, and the CA key stays out of the deployment.

**The CA.** It is a self-signed root that meets the tunnel's CA certificate requirements, saved as `ca.crt` and added to the tunnel with an Owner. We dedicate it to the tunnel for a specific reason: a connect token holder who could get a certificate for our tunnel domain from this CA could pose as our proxy. For later installs we reuse the active CA's `ca.crt` and skip creating and adding one, because each new CA occupies one of the tunnel's two places.

**The server certificate.** We issue `tls.crt` and `tls.key` directly from that CA, meeting the server certificate requirements. The certificate names either the wildcard `*.<your-tunnel-domain>` or the hostname of every route, for example `docs.abc123.tunnel.anthropic.com`. The domain comes from the tunnel's page. We check the certificate and proceed only when it passes.

**Deployment.** We delete the `setup` service from `docker-compose.yaml`, then copy the files from the deployment directory:

```bash
sudo install -m 0600 -o 65532 -g 65532 /path/to/tls.crt /path/to/tls.key data/
```

**Ongoing cost.** This option has neither a setup component nor a renewal job, so our team renews the server certificate before it expires.